`updated_at.gte` and `updated_at.gt` are RFC 3339 filters on the Compliance API's `GET /v1/compliance/apps/sessions/remote` that select remote sessions by transcript activity. The first matches activity at or after the given time, and the second matches activity after it. Either one can also return sessions whose activity came shortly before that time. Both require `order_by=updated_at`, which itself needs a time within the last 30 days on the first page.

```http
GET /v1/compliance/apps/sessions/remote?order_by=updated_at&updated_at.gt=<RFC 3339 time>
```